**Q: How do I decide between the 5-minute and 1-hour prompt cache on the Claude API? Is there a rule of thumb?**

Count how often a turn arrives after a pause. In Anthropic's measurements, when 1 turn in 10 followed a pause, the 5-minute default cost 54% more than the 1-hour duration. When it was 1 turn in 20, the two cost about the same. The tradeoff exists because 1-hour cache writes bill at 2x the input price and 5-minute writes at 1.25x. Answer quality is unaffected by choosing the longer duration. On latency, the 1-hour cache stayed warm after a pause, a result measured on earlier models. Pull the gaps between requests from your own logs to see which case you are closer to.